The App Publishing Checklist for in-meeting Zoom Apps, found in the partner-built Zoom plugin's in-meeting apps guide (anthropics/knowledge-work-plugins), goes beyond its security items. It calls for error handling for all SDK calls, a browser preview fallback UI, and testing on multiple screen sizes. The last item on the list is "Submit to Zoom Marketplace".